An attacker who reaches a network segment boundary can pivot through it if the services on the other side accept any caller from that network. For this reason, Anthropic's Zero Trust guide for AI agents demotes segmentation to a backstop and enforces isolation at the receiving end: services admit only explicitly named callers, each workload proves who it is with its own cryptographic identity, and east-west traffic that isn't needed gets blocked. The guide calls this identity-based isolation and places it at Foundation, the first of its three capability tiers for resource boundaries.